**The settings passed review, but nobody has sent a message**

A wedding planning app is a week from launching its vendor-matching agent. The agent's self-hosted Claude Managed Agents server sends model calls to a company gateway that checks Microsoft Entra ID tokens against its own app registration. The team has configured the `azure` credential supplier, proofread `scope`, and seen the server start. Someone proposes calling the work done.

One step remains before the `azure` supplier can be relied on: run a turn through the gateway, under the identity that the servers will actually use. The identity matters because the token is issued to the server's own Azure identity, and any app role that the registration requires has to be assigned to that identity. A trial under a different identity exercises a different token. The team starts a server under the production identity, creates a session, sends one message, and confirms that the agent's reply comes back through the gateway.